# Design note: session bootstrap in a Claude Code plugin

**Purpose.** Our plugin ships `SessionStart` hooks, which Claude Code runs as a session starts or resumes. They brief Claude, title the session, and fetch a shared skill.

**Briefing and title.** One JSON object carries both:

```json
{
  "hookSpecificOutput": {
    "hookEventName": "SessionStart",
    "additionalContext": "Current branch: feat/auth-refactor\nUncommitted changes: src/auth.ts, src/login.tsx\nActive issue: #4211 Migrate to OAuth2",
    "sessionTitle": "auth-refactor"
  }
}
```

**Shared skill.** The skill repository keeps a single `SKILL.md` at its root. A second hook updates or clones it, then asks Claude Code to re-scan skills:

```bash
git -C ~/.claude/skills/team-skills pull --quiet 2>/dev/null || \
  git -c protocol.file.allow=never clone --quiet https://git.example.com/your-org/team-skills.git ~/.claude/skills/team-skills

echo '{"hookSpecificOutput": {"hookEventName": "SessionStart", "reloadSkills": true}}'
```

We will replace the placeholder with the real HTTPS or SSH URL. Testing against a local folder path is not possible with this command, since `protocol.file.allow=never` prevents cloning from one.

**Scripted runs.** For automation we may add `initialUserMessage`, a string that serves as the first user message. Its scope is non-interactive `-p` runs and sessions in the Agent SDK, the VS Code extension, and the cloud. When the caller passes a prompt as well, the hook's message goes first and the caller's prompt takes the next turn.

**Rollout constraint.** Installation has to finish before the session starts. If the plugin completes its install once the SessionStart hooks have run, Claude Code ignores both `initialUserMessage` and `sessionTitle` from it.